A puzzle studio keeps an allowlist of Claude models for each job type. Its new job, writing sprawling escape-room campaign books, often needs more output than one request allows, so the allowlist should hold only models whose cut-off responses can be continued.

The relevant feature is Resumable Messages (beta, header `resumption-2026-10-08`), which lets one assistant turn span several requests by way of a resumption token. Fourteen models support it. In the Opus family they are `claude-opus-5-6`, `claude-opus-5-5`, `claude-opus-5` and `claude-opus-4-8`. Sonnet has `claude-sonnet-5-6`, `claude-sonnet-5-5` and `claude-sonnet-5`, and Haiku has `claude-haiku-5-5`. Fable contributes `claude-fable-5-2`, `claude-fable-5-1` and `claude-fable-5`, while Mythos contributes `claude-mythos-5-2`, `claude-mythos-5-1` and `claude-mythos-5`.

The studio can pick its allowlist from those IDs. Even on a supported model, a short response might not receive a token.